**The `id` of a Claude tool call**

`id` is the unique identifier that each `tool_use` block carries in a Claude Messages API response, next to the tool's `name` and its structured `input`. Its job is to connect a call with the result of that call. The `tool_result` block that answers the call must hold the identical value in its `tool_use_id` field. In the Python SDK, with `tool_use` holding the block and `result` holding the tool's output, the value is copied straight across:

```python
{
    "type": "tool_result",
    "tool_use_id": tool_use.id,
    "content": json.dumps(result),
}
```